**`image_url_resigned`: leads and diff line**

`image_url_resigned` (kind `media_content_changed`) is reported by the Claude API's preserved thinking check, which validates the history before replayed `thinking` blocks. It applies when a URL-sourced image or document block changed, or when its bytes differ from the first fetch. The request diff script `prefix_diff.py` shows `content[j] (image) changed`. Start with URL re-signing and re-upload code. The comparison is on bytes, not the URL string, so a rotated URL returning identical bytes passes.